A support operations lead at a logistics firm wants a program on a Linux server to sit in on weekly Zoom calls, capture what is said, and produce transcripts without anyone opening a laptop. She is looking for guidance that Claude can draw on while helping her team build it.

The `meeting-sdk/linux` skill fits this need. It belongs to the partner-built Zoom plugin in the anthropics/knowledge-work-plugins repository on GitHub, at `partner-built/zoom-plugin/skills/meeting-sdk/linux/SKILL.md`. Its subject is headless meeting bots, meaning programs that join a meeting with no graphical interface, built with the Zoom Meeting SDK on Linux. The guidance spans server-side meeting participation, raw media capture, transcription and AI-powered meeting automation. To use it, she installs the Zoom plugin directory as a local Claude plugin; its manifest is `.claude-plugin/plugin.json`.